Mei, a graduate student, built a working example with the Claude API and is shaping it into a notebook for Anthropic's claude-cookbooks repository. Along the way she tried a second method, found ways to make the code run more efficiently, and collected a few papers. She does not want these to clutter the main walkthrough.

Three of the optional sections named in the repository's cookbook-audit skill, a rubric-based guide for reviewing notebooks, match her material. Variations is for alternative approaches or extensions, so her second method goes there. Performance Notes is for optimization considerations. Further Reading holds links to relevant docs, papers or deeper explanations, which suits her papers. Linking out fits the skill's stance that cookbooks are not reference docs: they link to appropriate resources in the documentation as needed and do not exhaustively document every parameter.